# Five mistaken beliefs about custom tool loops in Claude Managed Agents

A Python Managed Agents client answers `agent.custom_tool_use` events with either the simple streaming loop (a `for` loop over `client.beta.sessions.events.stream(session.id)`) or the `async` reference custom tool loop. These assumptions about them are wrong.

**"The short loop is enough for production."** It isn't when real users rely on the client and a call either can need approval or can last longer than 325 seconds. Build that client from the reference loop.

**"Interrupting cancels a pending tool."** In the simple loop it doesn't. Suppose an interrupt closes a call while a person is still deciding, and the person then approves. The tool had not started, but the simple loop runs it. The reference loop covers this case.

**"The `ask` case covers every tool."** In the simple loop, the branch for `evaluated_permission` `"ask"` sits inside the `agent.custom_tool_use` case. Approval pauses on built-in tools and MCP tools go unanswered until you add an `ask` branch for them.

**"Startup order is the same for both."** The simple loop needs its stream open before the `user.message` goes out. The reference loop needs the `user.message` sent before it begins.

**"Only my approval screen can approve a call."** The reference loop follows whichever `user.tool_confirmation` for the call is processed first, from any sender. A script able to use an API key, a Claude API access token or a self-hosted worker's cloud credentials can allow its own call that way. Keep those credentials away from scripts.